**Root outputs and remote state in the Anthropic Terraform provider's REVIEW.md**

REVIEW.md of the Anthropic Terraform provider points out that the values stored in Terraform state have readers beyond the resource itself. Root outputs read those stored values, and so do the `terraform_remote_state` consumers behind the outputs. The file draws the consequence for reviewers: an attribute that is renamed or retyped breaks configurations that never mention the resource at all.